The dict form of `grade` is required in `results.jsonl` whenever an eval built with the `/claude-api build-eval` workflow tracks more than one quality metric for a Claude app. It is keyed by metric id, and the runner populates every id on every case:

```json
{"precision": 1.0, "recall": 1.0, "specificity": 0.0}
```

The report adapter takes per-case scores from `grade` and from nowhere else. If several metrics are declared and `grade` is a bare bool or number, each metric column renders as a dash.